**Reviewing a colleague's PR that detaches our EFS bucket. Why is there a `human_review` line in it? It looks unrelated to storage.**

It's there because Anthropic might refuse a detach that leaves Anthropic Human Review off. Setting `inference_data_privacy.human_review` to type `enabled` turns Anthropic Human Review back on in the same Admin API request that removes the customer-owned S3 bucket. In the Python SDK, the call for Enterprise Frontier Safeguards (EFS, in beta) is:

```python
client = anthropic.Anthropic()

workspace = client.beta.organization.workspaces.update(
    "wrkspc_01JwQvzr7rXLA5AGx3HKfFUJ",
    inference_data_privacy={
        "safeguards_storage": {"type": "internal"},
        "human_review": {"type": "enabled"},
    },
    betas=["efs-2026-10-01"],
)
```

If your organization's policy requires Anthropic Human Review to be off, or requires customer-owned storage, this request fails with `workspace_policy_violation` for a workspace that keeps Sealed Safety Data. Change the policy before sending it.